The Verification Portal, where companies apply for Enterprise Frontier Safeguards (EFS, in beta), should stay closed in a company's internal organization until approval arrives. This applies on Claude Platform to a company that serves customers from a separate organization. Opening the portal from the internal organization beforehand can block the link. The company applies from the customer-serving organization, then links the internal organization after approval.